Suppose a Claude Managed Agents agent should have the agent toolset but neither search the web nor fetch pages. Each unwanted tool gets its own entry with `enabled: false` in a `configs` list, alongside a `default_config` that sets the permission policy. Both fields sit on the `agent_toolset_20260401` entry that is passed in `tools` at agent creation, shown here with the TypeScript SDK.

```ts
const agent = await client.beta.agents.create({
  name: "Coding Assistant",
  model: "claude-opus-5-6",
  system: "You are a helpful coding agent.",
  tools: [{
    type: "agent_toolset_20260401",
    default_config: { permission_policy: { type: "auto" } },
    configs: [
      { name: "web_search", enabled: false },
      { name: "web_fetch", enabled: false },
    ],
  }],
});
```